**I expected `parent_agent_id` to be set on every subagent message, but I'm seeing `None`. This is the Python Agent SDK's `SessionMessage`. What am I missing?**

That field covers only nested subagents, meaning subagents whose parent is itself a subagent. On a `SessionMessage` (the type returned by `get_session_messages()`) that comes from a nested subagent, `parent_agent_id` holds the agent id of the parent subagent.

It is `None` in three cases: main-session messages, messages from top-level subagents, and older sessions. Your messages may well come from top-level subagents. For subagent messages, the related field `parent_tool_use_id` gives the id of the `Agent` tool-use block that spawned them.

Check your installed version too, because `parent_agent_id` requires Python Agent SDK 0.2.140 or later.